During a code review, a tech lead notices that a teammate copied a request path from a sample workflow, and she wonders whether a sample is a trustworthy place to get it.

The Zoom plugin, a partner-built Claude plugin in Anthropic's knowledge-work-plugins repository, separates the two jobs within its rest-api skill. The file `references/video-management.md` is meant for endpoint discovery and inventory of the Zoom Video Management API. Its methods and paths are generated from the `paths` object of the official Zoom API Hub, which ties them to Zoom's own OpenAPI document. The `../examples/` directory, named relative to that file, is for orchestration patterns, meaning how calls are combined, and the plugin says it is not the canonical source of path names. The lead asks her teammate to verify the path against the reference file and to keep the example for the sequence of steps.